**Architecture Review: Proposal to Use a Claude Agent for Ticket Sorting**

*Proposal under review:* build support-ticket sorting on the Claude API as an agent, meaning that Claude receives basic tools and works out its own plan for each ticket.

**Comment 1: The steps are already known.** The proposal itself lists the sequence: read the ticket, assign a category, draft a reply. A task whose exact order of steps can be written down fits a workflow, which is a predefined series of calls to Claude.

**Comment 2: Testing.** The proposal doesn't say how the agent will be evaluated. Agents are more challenging to instrument, test and evaluate, because we often won't know which series of steps a run will take. With a workflow we know each exact step, and evaluation becomes far easier.

**Comment 3: Design effort.** The author notes that a workflow needs more upfront planning and design work. That is correct, and it is a real downside. I think three specified steps are worth it here.

**Comment 4: Flexibility.** An agent's strength is that Claude can combine tools in unexpected ways to finish many different kinds of tasks. Ticket sorting is one kind of task, so we would accept the agent's downsides without using its main benefit.

**Comment 5: What users need.** Our job is to solve the problem reliably. Support staff want sorting that works consistently and probably won't care whether an agent does it. The usual guidance is to build workflows where possible and turn to agents only when truly required.

*Verdict:* changes requested. Please resubmit as a three-step workflow.